Can an organization spend its committed, prioritized Claude API capacity on any kind of workload? It cannot: the capacity applies to Messages API requests for supported models, and Managed Agents is excluded. The feature in question is service tiers, which is legacy and is not available for Managed Agents. Priority Tier is one of those service tiers, so it is ruled out for Managed Agents as well, even for an organization whose commitment, no longer offered for purchase, still runs until its contract end date.